**Fractional pixels round down when a driver rescales points**

A pointer at display pixel (1281, 721) on a 2560x1440 screen falls between pixels of a 1280x720 screenshot. The scaling pattern for a beta computer toolset driver rounds down, reporting (640, 360). Going the other way, screenshot point `[640, 360]` lands on display pixel (1280, 720), computed as `x * DISPLAY_SIZE[0] // width` with the screenshot's width. In a Python SDK driver the rounding comes from floor division, `//`, and in TypeScript from `Math.floor`.

```python
SCREENSHOT_SIZE = (1280, 720)
DISPLAY_SIZE = (2560, 1440)


def to_screenshot(x: int, y: int) -> tuple[int, int]:
    width, height = DISPLAY_SIZE
    return x * SCREENSHOT_SIZE[0] // width, y * SCREENSHOT_SIZE[1] // height


to_screenshot(1281, 721)  # (640, 360)
```